**Inviting someone to an organization through the Claude API**

To ask a user to join an organization, a caller of the Claude API issues an invite, and that invitation is made by email. The request is a `POST` to `/v1/organizations/invites`, a path among the API's beta Organization endpoints. Once an invite exists, it can be looked up by ID with `GET /v1/organizations/invites/{invite_id}`. The endpoint that issues the invitation in the first place is called Create Invite.